A developer running a recipe-scaling app has tuned her prompts for weeks and worries that the model behind them could be swapped overnight. She wants to know what to put in her Claude API requests so that the same model keeps answering.

A Claude model ID does this. Each ID identifies a pinned version, and the underlying model stays constant for the lifetime of that ID. Both `claude-sonnet-4-6` and the dated `claude-haiku-4-5-20251001` are model IDs in this sense.

The guarantee has one boundary: it does not extend to the convenience aliases that the Claude API accepts for some earlier models. The short name `claude-haiku-4-5` is such an alias, pointing to the most recent dated snapshot of that minor version. If her app uses Claude Haiku 4.5, she should send `claude-haiku-4-5-20251001` to get the pinned version.